A university librarian and a developer are building a reading-list assistant on the Claude Messages API. She wants footnotes that point readers to supporting passages to appear while an answer streams in. The developer's first version models every footnote with a single page-based class.

One class does not cover what the stream can send. References arrive in `content_block_delta` events whose `delta` has the type `citations_delta`, and the payload is in the `citation` field. That `citation` can be any of five object types: `CitationCharLocation`, `CitationPageLocation`, `CitationContentBlockLocation`, `CitationsWebSearchResultLocation` or `CitationsSearchResultLocation`. The first three names begin with `Citation`, and the last two begin with `Citations`.

```python
delta = event["delta"]
if delta["type"] == "citations_delta":
    footnotes.append(delta["citation"])
```

This Python collects each citation as it arrives, and the developer writes a footnote formatter for each of the five types.